Between contracts, a marketing consultant plans to cancel his Claude Max subscription. He still has prepaid money left for usage beyond his plan's limits and hopes either to get it back or to keep chatting on it after the subscription ends.

Neither happens. The prepaid money is his usage credit balance, which funds pay-as-you-go usage on the Pro, Max, and Ultra plans. Canceling a subscription doesn't refund usage credits. The balance stays on his account, but usage credits can only be used with an active paid plan, so he can't spend it while he has none. Refund exceptions apply where local law requires them or in cases of fraud. He should also check his expiration dates on the Usage page in Settings, since credits purchased on or after December 7, 2026 generally expire 12 months after purchase.